A safety issue report is an email to Anthropic describing a safety problem in its Claude models. Anthropic welcomes these reports because they help it enhance the safety and harmlessness of the models. The same email channel accepts reports of the opposite kind of trouble, where Anthropic's safety mechanisms cause user experience issues. In both cases the message should include enough detail for Anthropic to replicate the issue.